# Timeline: Getting Started with the Skill 9 Meta-Framework

The bio-research plugin in Anthropic's knowledge-work-plugins GitHub repository includes a skill called scientific-problem-selection. One of its reference files, Skill 9 (Meta-Framework), guides a researcher through Skills 1-8, from a vague idea to a project plan. It closes with a getting-started plan laid out over four time horizons.

**This week.** The researcher blocks time in the calendar, with 1-2 hours enough to start. They gather their context, meaning background, goals and constraints, begin Skill 1 (Intuition Pumps, the ideation step), and tell Claude their starting point.

**This month.** Skills 1-4 come first and form the foundation: ideation, risk assessment, impact assessment and parameter strategy. The researcher shares the result with a mentor for an alignment check and iterates if major changes are needed. Skills 5-8, the execution planning stage, are completed after that. They cover the decision tree, the adversity playbook, problem inversion and the integrated plan.

**This quarter.** Project execution begins, supported by living documents, which are the planning files kept for ongoing use and updated as the work proceeds. The decision tree is updated monthly and the risk assessment is reviewed quarterly. Adversities are logged together with the responses to them.

**This year.** The researcher executes the planned project, turns to the frameworks when stuck, and keeps updating the living documents. The last item applies to the method itself: the researcher evaluates the process and refines it.